**`max_tokens` and incomplete tool use blocks in the Claude API**

Raising the `max_tokens` parameter was the fix for a Claude API response that contained an incomplete tool use block, according to the Claude Cookbook guide "Retrieval augmented generation" (July 2, 2024, written for older Claude 3 models). With a higher value, the complete response came back with the full tool use block. The guide's evaluation rejected an alternative that extracted partial information from the incomplete block and executed the tool client-side, since that approach was not recommended and could lead to errors or unexpected behavior.